After a study visit, a volunteer's job is affected by something that may trace back to the study, though no one was physically hurt and the cause isn't proven. The junior investigator handling the case doubts that it matters for reporting.

The Office for Human Research Protections (OHRP) definition of an unanticipated problem bears on both doubts. It appears as example text in section 8.4.1 of the clinical protocol template in the clinical-trial-protocol skill, in Anthropic's anthropics/healthcare repository. The event needs to be related or possibly related to participation, and "possibly related" means there is a reasonable possibility that the incident, experience or outcome may have been caused by the procedures involved in the research. Harm includes physical, psychological, economic or social harm, so a non-physical loss can qualify. The event must also be unexpected and suggest greater risk of harm than was previously known or recognized.